# Troubleshooting: a Claude API memory store that won't attach, won't update, or looks stale

A memory store is a named, workspace-scoped container for agent memories. Attaching it through `resources[]` on a Managed Agents session mounts it as a directory with read and write access for the agent. Stores are created through the beta endpoint `POST /v1/memory_stores`, which returns a `BetaManagedAgentsMemoryStore` object. The entries below rely on that object's fields.

**The store can't be attached to a new session.**
First confirm that you are identifying it by its `id`, the value beginning with `memstore_`. Then look at `archived_at`. A `null` there means the store has not been archived, and an RFC 3339 timestamp means it has. Archived stores can't be attached to new sessions.

**Creating or updating a memory doesn't work, or the store's own fields can't be changed.**
Check `archived_at` again. After archiving, memories can be neither created nor updated, and the store itself can't be updated.

**Can the archive be reversed?**
No. Archiving can't be undone. Four operations remain available on an archived store: reading its memories, deleting its memories, redacting their versions, and deleting the store.

**The agent has been writing memories, yet `updated_at` hasn't moved.**
This is expected. The timestamp tracks the store record and not its contents. It advances when `name`, `description` or `metadata` changes, and also when the store is archived. Changes to memories leave it as it was.

**`updated_at` moved, but nobody edited the name, description or metadata.**
Archiving also updates that field, so see whether `archived_at` now holds a timestamp.